**Pointing the Python client at a test server through a proxy**

*New to this. We have a test server that stands in for the Claude API, and I can only reach it through a proxy. Where do those two addresses go in the Anthropic Python SDK?*

They go in two different places. The server address is the `base_url` argument of `Anthropic`. The proxy belongs to the HTTP client, so you set it on a `DefaultHttpxClient` (the SDK's HTTP client class that preserves its default configuration) and pass that as `http_client`:

```python
from anthropic import Anthropic, DefaultHttpxClient

client = Anthropic(
    base_url="http://my.test.server.example.com:8083",
    http_client=DefaultHttpxClient(
        proxy="http://my.test.proxy.example.com",
    ),
)
```

If you would prefer to keep the server address out of your code, leave off `base_url` and set the `ANTHROPIC_BASE_URL` environment variable instead.